# How to port a thinking-off service from Claude Sonnet 5.5 to Claude Sonnet 5.6

Suppose a ticket-routing service calls Claude Sonnet 5.5 through the Claude API with thinking switched off. Claude Sonnet 5.6 (`claude-sonnet-5-6`) offers the best combination of speed and intelligence for well-scoped coding, agent, and enterprise workloads, but it has no off switch for thinking. Four steps carry the service across.

**1. Drop the off setting.** On Claude Sonnet 5.5 this fragment turns thinking off:

```json
{"thinking": {"type": "between_tools"}}
```

Claude Sonnet 5.6 answers it with a 400 error, and the message begins `"thinking.type.between_tools" is not supported for this model.` Every request to this model runs with adaptive thinking.

**2. Select adaptive thinking.** Either leave the `thinking` field out of the request (it is spelled `Thinking` in the C# and Go SDKs) or state the mode outright:

```json
{"thinking": {"type": "adaptive"}}
```

**3. Set effort to `low`.** Adaptive thinking at `low` effort is the replacement for running with thinking off. The level has to be set explicitly, because Claude Sonnet 5.6 uses `medium` when none is given. Claude Sonnet 5.5 uses `high` in that case.

**4. Rework the code that reads responses.** This step is needed even when the API raises no error. Three things differ on Claude Sonnet 5.6:

- The response can begin with `thinking` blocks, so the first block may not be the routing answer.
- Thinking uses up part of `max_tokens`, which Java and PHP call `maxTokens` and C# and Go call `MaxTokens`.
- Progress updates between tool calls are returned empty by default, which matters to any display that shows them.